Uploaded files and URL-based files should not both be forced through one JSON shape when an app calls Zoom Scribe's synchronous fast mode. Each gets its own request path. For an upload, the client sends multipart to the app's backend, and the backend's upload proxy sends `multipart/form-data` to `/aiservices/scribe/transcribe`. For a URL-based submit, the backend sends a JSON body containing a `file` URL. This one-model-per-service-boundary approach is the preferred fix for request-shape mismatches in the Scribe troubleshooting guide of the partner-built Zoom plugin, found in anthropics/knowledge-work-plugins.